**`ant auth login` in the Chat SDK × Managed Agents quickstart**

`ant auth login` is one of two ways to authenticate the quickstart locally. Run it once and leave the API key out of `.env`; the Anthropic SDK discovers the CLI credentials by itself.

```
ant auth login
```

The alternative is to uncomment and fill in `ANTHROPIC_API_KEY` in `.env`. The organization matters as well: token previews, which stream a reply token by token, are part of the 2026-07-01 Managed Agents update, so the credentials should belong to an organization that has that update.